**Where do the readable Transcripts end up under EFS, and how many buckets should I budget for?**

They go to the Case bucket, which you pick under **Safety Case and Transcript storage**. Anthropic delivers a workspace's Transcripts and Safety Cases there in a form your team can read. Enterprise Frontier Safeguards (EFS, in beta) requires a Case bucket on two platforms: Claude Platform on AWS and Claude Models on Google Cloud (Anthropic managed).

Budget for one bucket to fill both roles. The same bucket can serve as the Case bucket and as the Safety data bucket that holds encrypted Sealed Safety Data. Selecting a different bucket is risky: it might not receive Transcripts and Safety Cases, even when the save succeeds.